Jonas, a student working through the Claude Cookbook's retrieval augmented generation (RAG) guide, is puzzled. For many test questions the search finds every passage it should, yet the score for how much of the fetched text was relevant stays well below 1. He starts hunting for a bug.

A likely cause is a design choice: the guide's RAG system retrieves a minimum of 3 chunks, or text passages, per query. This may affect precision, the proportion of retrieved chunks that are correct. If a question has two correct chunks and three are returned, precision cannot exceed 2/3, even when recall, the share of correct chunks found, is a perfect 1.

The minimum favors recall over precision. In the recorded run, the basic pipeline averaged 0.43 precision and 0.66 recall. Jonas should read his precision figure with the three-chunk minimum in mind.